**An agent to clear a mountain of flaky tests**

The maintainers of a video-editing application have hundreds of tests that fail intermittently. They want an agent that reads code, reruns tests, tries fixes, and keeps going through a long session.

Claude Opus 5.6 matches that job: Anthropic released it on December 21, 2026 as a model built for long-running agentic coding and knowledge work. Requests select it by model ID:

```text
claude-opus-5-6
```

The launch price was $4 USD per MTok (million tokens) of input and $20 USD per MTok of output. At those rates, a run that uses 10 MTok of input and 2 MTok of output comes to $40 plus $40, or $80.

One condition comes with the model. Claude Opus 5.6 requires 30-day data retention unless the organization is eligible to use it with zero data retention (ZDR).